To tell Claude which JSON fields to produce through tool use, list them in a `properties` map, give each a `type` and usually a `description`, name the mandatory ones in a `required` list, and mark the whole as `"type": "object"`. That structure is the `input_schema`. Together with a `name` and a `description`, it makes one tool dictionary inside a `tools` list, the format used in Python by the April 2024 Claude Cookbook recipe on JSON extraction. A two-field excerpt of its summary tool:

```python
tools = [
    {
        "name": "print_summary",
        "description": "Prints a summary of the article.",
        "input_schema": {
            "type": "object",
            "properties": {
                "author": {"type": "string", "description": "Name of the article author"},
                "persuasion": {
                    "type": "number",
                    "description": "Article's persuasion score, 0.0-1.0 (inclusive)",
                },
            },
            "required": ["author", "persuasion"],
        },
    }
]
```